The `value` field in each `limits` item of a Set Workspace Rate Limits request (Claude API, beta organization API) takes an integer or `null`. An integer sets the workspace override for the limiter named in `type`, with a minimum of 0 and a maximum of 9007199254740991. A `null` clears the override, and the workspace falls back to the organization limit. This body clears one override:

```json
{"limits": [{"type": "input_tokens_per_minute", "value": null}]}
```